# Chat thread: "my report session looks frozen"

*From a team channel about a self-hosted Claude Managed Agents server. The console mentioned is the webpage that this server serves at its API address. Mateo has the `user` role, and Priya is an administrator.*

**Mateo:** I started a session in the console before lunch and closed the tab. How do I get back to it?

**Priya:** Select **Sessions** in the sidebar, then select yours. That list is how you open any session, including ones an application started through the API, as far as your role allows.

**Mateo:** Found it. The badge says **Idle**, so I guess it finished?

**Priya:** Not necessarily. The badge also reads **Idle** while a tool call is waiting for you. Look at the tool call's card.

**Mateo:** It has **Approve** and **Deny** on it.

**Priya:** Then the decision is yours. Choose one, and the page will update as the agent works.

**Mateo:** Approved, and it's moving. Lena asked me to look at her session as well, but my list doesn't have it.

**Priya:** That's expected. With the `user` or `developer` role you see only the agents, sessions, vaults, memory stores, and skills that you created under your own sign-in. Environments are the exception, since you see all of them. I can see everything on the server, so I'll open hers.

**Mateo:** Could I fetch it through the API instead?

**Priya:** No, your role limits the API the same way.

**Priya:** Lena's has a different cause. Her blank agent's first `bash` call needs a worker, and the **Workers** tab for her environment shows none. The call waits until a worker runs it.